The desktop app is not required for Claude Cowork, because Cowork also runs on web and mobile. What the desktop app adds is reach that web and mobile lack: the folders and applications on the user's own computer. Anthropic's advice is to start with the desktop app if that is where the user's work lives.